**Draft team policy: issuing Developer API keys for Claude, with rationale**

This policy covers Developer API keys, the Claude Console secrets that our applications send to call Claude. Each rule is followed by the platform behavior behind it.

**Rule 1. Shared and unattended workloads that need a key use a service account key.**
*Why:* Such a key keeps working when an individual leaves. Requests go to the organization admins, the only people able to create service account keys.

**Rule 2. The Never expiration is allowed only for keys stored in our secrets manager.**
*Why:* **Never** exists for keys that you keep in a secrets manager and rotate yourself. If our organization adopts a maximum expiration policy, this rule becomes moot: the Console then stops offering **Never** and limits presets and custom dates to the maximum.

**Rule 3. New keys are not scoped to the default workspace.**
*Why:* The default workspace has no member list. Any organization developer or admin can therefore create personal keys and legacy workspace keys in it. To enforce the rule, an organization admin turns off **Allow creating new API keys in default workspace** on the Console's Security page. That setting applies only to keys scoped to the default workspace.

**Rule 4. Engineers who work across projects may hold an organization-scoped personal key.**
*Why:* Organization developers and admins can create these keys, which work in several workspaces. The setting in Rule 3 does not control them.

**Rule 5. A full freeze on new keys needs an admin decision.**
*Why:* The other Security page setting, **Allow creating new API keys**, governs key creation across the whole organization, so switching it off reaches every team.